Fischbach & Walsh's methodology from Cell (2024) is the basis of one skill, or domain-specific workflow, in the anthropics/life-sciences marketplace for Claude Code. The skill offers a systematic framework for choosing which scientific problem to work on and for making strategic research decisions. It is listed under the name Scientific Problem Selection, with the plugin ID `scientific-problem-selection@life-sciences`.